**Q: My cleanup script removed a Slack channel from Claude Tag, retried the call, and got a 404 the second time. I take it that's expected and not a sign the first call failed?**

That is expected. In Anthropic's beta Organization API, the channel's identifier returns 404 as soon as the Remove Slack Channel request (`DELETE /v1/organizations/claude_tag/slack_channels/{id}`) returns, so repeating the removal also yields 404. Your script should handle two other outcomes as well. Trying to remove a group direct message returns 400, and the same 400 comes back for a channel that holds configuration the Organization API does not manage.